A university lab technician, Ngozi, prepares identical machines for a semester of teaching and wants every seat to keep the same app build until the course ends. Some of the machines run Linux.

For Claude Desktop on third-party (3P), she sets the managed-configuration key `disableAutoUpdates` to `true`. That turns off auto-updates: the app stops sending requests to Anthropic's update feed and stops downloading new builds.

The Linux machines need a second step. No managed-configuration key turns off `apt` updates, so those are handled on the device, where Ngozi also has to keep Anthropic's apt repository off the machine. If she set only the key and left the repository in place, she would have covered just the app's own update connection.

The key concerns updates alone. Telemetry, the model catalog request, and the Web Fetch domain check each have separate keys.